**Worked example: an Owner account scare with two Claude Enterprise MCP tunnels**

An organization on Claude Enterprise has two active MCP tunnels, A and B, and suspects an intruder in an Owner's account. The team secures the account first and only then checks both tunnels. For each one, the engineer who runs the stack lists the certificate authorities (CAs) that should exist, and an Owner compares the list with **Certificates** on the tunnel's page and checks each token.

**Tunnel A** runs on Helm, with one running install and one stopped install. The engineer prints the CA fingerprint of both, giving each install's own name and cluster context. The stopped install, which has connected to tunnel A before, prints nothing. That result means the old fingerprint belongs on the list, so the engineer copies it from the team's records. The Owner matches every certificate and recognizes every token, so no case applies.

**Tunnel B** runs on Docker Compose, so the engineer prints the fingerprint from the install's own deployment directory. The team had recently started moving to a new CA and then gone back to the old one. A proxy might still serve a certificate from the new CA, so the new fingerprint is listed as well. The certificates match, but one token is used by no host and recognized by no Owner. The Owner revokes it, and the team responds to a compromised tunnel.

When the Owner reaches the archive step for tunnel B, that step points to the check again. Tunnel B already failed, so it needs no second check.